The `add` method under `client.beta().sessions().resources()` gives a Managed Agents session that has already started one more file. This beta call in the Anthropic Java SDK takes the session ID and a `ResourceAddParams`. Inside it sits a `BetaManagedAgentsFileResourceParams`, which can be built from nothing more than the ID of the uploaded file, shown here as `file.id()`.

```java
var resource = client.beta().sessions().resources().add(session.id(), ResourceAddParams.builder()
    .betaManagedAgentsFileResourceParams(BetaManagedAgentsFileResourceParams.builder()
        .fileId(file.id())
        .build())
    .build());
```